For a monthly newsletter, a developer at a craft brewery wants to quote the most interesting questions that employees put to Cowork in the cloud. The script grabs every message with the `user` role and prints the session owner's name beside it.

That shortcut rests on two assumptions that fail for remote session transcripts in the Compliance API, the Claude Enterprise transcripts of sessions that run in the cloud. First, not every `user` message in them comes from a person, so the role alone does not prove that an employee typed the text. Second, these transcripts do not include every message that Claude received, so a reply may relate to input that is not visible.

The script can shortlist candidates, and an editor should confirm authorship with the employee before attaching a name to a quote.